The business-pulse skill in Anthropic's small-business plugin reads HubSpot for pipeline by stage, deals moved or closed, deals gone cold and new leads. Google Calendar supplies meetings, deadlines and events this week and in the next 7 days. Gmail or Microsoft 365 supplies urgent threads, customer complaints and time-sensitive requests, while Slack, Teams or RingEx Chat supplies urgent internal signals. If connected, Zoho Desk adds open tickets and escalations, and DocuSign adds unsigned envelopes, flagged once they are more than a few days old.